**Q: My plan is to write a little reflection utility that dumps every method of the Anthropic Java SDK classes, so I never guess a name wrong. Sensible?**

Skip it. A reflection program has to be compiled and run, and that first build is slow. In many environments it is slow enough to get pushed to the background, which leaves you polling for it to finish.

Locate names directly from the jar with `jar tf <anthropic-java-core jar> | grep -i <term>` or `javap -classpath <jar> com.anthropic.models....`. Then write your real Claude API code with those names and compile it. If a member is wrong, the compiler reports `cannot find symbol` and points at the offending spot, so you can correct it there.